A local newspaper will put its archive and events MCP servers under different subdomains, and its developer is deciding which names the server certificate should list.

For MCP tunnels on Claude Platform (research preview), the certificate's Subject Alternative Name (SAN) must include the wildcard `*.<tunnel-domain>`. In the manual Docker Compose flow, an extension file supplies it, with `TUNNEL_DOMAIN` holding the tunnel's domain:

```bash
cat > data/tls.ext <<EOF
subjectAltName = DNS:${TUNNEL_DOMAIN},DNS:*.${TUNNEL_DOMAIN}
authorityKeyIdentifier = keyid,issuer
extendedKeyUsage = serverAuth
EOF
```

The SAN line names both the bare domain and the wildcard. The other two lines add the authority key identifier and mark the certificate for server authentication.

Apply the file at signing time by passing `-extfile data/tls.ext` to `openssl x509 -req`. That option works on OpenSSL 1.1.x. The alternative, `-copy_extensions`, exists only in OpenSSL 3.0+.